"No differences found, so we saved money on that call." That line appears in the weekly report of a grant-writing tool, whose developer has the Claude API compare each request with the previous one and counts every clean comparison as a cache hit.

The count rests on a misreading. Cache diagnostics, enabled by sending a `diagnostics` object with `previous_message_id`, compares request structure only. Its result is independent of whether the prompt cache actually hit, so a clean comparison is no proof that cached tokens were read.

The report needs two values from each response. The `diagnostics` field says whether and where the request diverged from the previous one. The `usage.cache_read_input_tokens` field, which drops to zero when the cache is invalidated, shows what was read from cache. The developer logs both and reads them together.